A data analyst who writes Python every day has been asked to link Claude to her department's outside services and data sources. She learns best by building something, and she would like guided practice in a language she already knows rather than piecing together scattered examples.

Claude Academy has a course for this, called Introduction to Model Context Protocol. The Model Context Protocol (MCP) is a way of connecting Claude to outside services and data without defining and running every tool yourself. In the course, learners build both MCP servers and MCP clients, and they do it using the Python SDK. Since she already works in Python, she can take the course and get hands-on experience with both the server and client sides.